The no-PHI confirmation that a company makes to get Enterprise Frontier Safeguards (EFS) for an organization has a consequence for HIPAA readiness on the Claude API. Anthropic adds a record that the organization doesn't process protected health information (PHI). With that record in place, the organization can't turn on HIPAA readiness through the Claude Console or through a negotiated Business Associate Agreement (BAA), and the Console hides the **HIPAA compliance** card. Workloads that process PHI need a separate organization.